`org_sensitivity_label_blocked` and `org_sensitivity_label_unblocked` are Claude Enterprise audit log events with a date added of 2026-11-23. The first records a sensitivity label being added to the organization's blocked labels, and its event info holds `entra_tenant_id`, `label_id`, `signer_oid_hash` and `role_template_id`. The second records a label being removed from the blocked labels, including when the label's Microsoft Entra tenant was disconnected. It carries `entra_tenant_id` and `label_id`.